A marketing lead is launching a campaign that half the office calls by a codename and the other half calls "the rebrand." She also wants Claude to know what her company calls its software and its regular meetings.

The memory-management skill in Anthropic's productivity plugin covers both needs with templates. A project file at `memory/projects/{name}.md` records the codename, other names and status:

```markdown
**Codename:** Phoenix
**Also called:** "the migration"
**Status:** Active, launching Q2
```

What It Is, Key People and Context sections follow. For the company itself, `memory/context/company.md` has three tables. Tools & Systems lists each tool, its use and its internal name, such as Salesforce being "SF" or "the CRM." Teams lists what each team does and its key people, and Processes explains entries such as "Ship review," a Thursday deploy approval.